**How do I drop just one event type from an Anthropic organization webhook? I can't find a "remove event" call.**

Send an update with the list you want to end up with. For organization webhook endpoints, in beta on the Claude API, a non-empty `enabled_events` array in an update replaces the whole existing list; it isn't merged with it.

Suppose an endpoint receives `external_key.failed`, `external_key.recovered`, and `external_storage.failed`, and you want to drop the third. Send this to `POST /v1/organizations/webhooks/{webhook_endpoint_id}`:

```json
{"enabled_events": ["external_key.failed", "external_key.recovered"]}
```

Adding a type works the same way: include every type you want to keep, or the ones you omit are lost. An empty array is the exception, since it leaves the current event types in place.